Who writes to the database that holds UI state in the email-agent demo? Actions update it, listeners update it, and components can write to it through their lifecycle code. Reading flows the other way, from the database up to the React components that display the state in the user interface. This read and write arrangement is the architecture of the UI State and Components Specification in the anthropics/claude-agent-sdk-demos repository.